Priya maintains an internal dashboard showing who did what in her company's Claude organization. Some rows have a blank "who" column, because her code expects a user ID or a service account ID and these records contain neither.

The dashboard reads the Compliance API's activity feed, `GET /v1/compliance/activities`, and the blank rows have an `actor` of type `federated_actor`. That is an external identity asserted by a trusted provider, acting without an Anthropic-provisioned account or service account.

To label such rows, Priya reads `actor.provider.type`, which is one of `aws`, `azure`, `gcp` or `oidc`. She then shows `actor.subject`, the provider's verified identifier for the caller. Its form depends on the provider, so one parsing rule will not fit all four. The `subject`, `ip_address` and `user_agent` fields are each optional and can be null, so the dashboard needs a fallback label.